**Cases on top or variants on top?**

*On past dashboards I've always opened with the big grid of test items and put the summary underneath. Should a custom results page for a Claude API eval hillclimb follow that order?*

Reverse it. An extra results page, the static HTML file you build in addition to `report.html`, goes variants first, then cases. A variant is one version of the app tried during the hillclimb. After the header that says what the page shows, the first table has one row per variant. The second table has one row per eval case, with every variant's score for that case side by side. A chart is optional, so these two tables in this order make up the required layout.